Only one OpenShell driver has been used to run the claude-quickstarts demo that confines Claude Managed Agents sessions in NVIDIA OpenShell sandboxes (`managed-agents/self-hosted-sandboxes/openshell`). With it, each session's sandbox is a container, and those containers run on the gateway's own host, the machine where OpenShell's sandbox-creating service lives. That driver is OpenShell's Docker driver.